`scripts.aggregate_benchmark` is the aggregation script of Anthropic's skill-creator skill in the claude-plugins-official repository. After the runs are graded, Claude runs it from the skill-creator directory:

```bash
python -m scripts.aggregate_benchmark <workspace>/iteration-N --skill-name <name>
```

The script produces two files, `benchmark.json` and `benchmark.md`. They report pass_rate, time and tokens for each configuration, such as the runs with the skill and the baseline runs, given as mean ± stddev along with the delta.